Claude Fable 5.2 differs from Claude Fable 5.1 in four ways that can break an integration:

1. A request that fails the prefix check, which detects edits to content before a thinking block, gets a 400 error.
2. Its thinking blocks are unreadable to most models, so returning to Claude Fable 5.1 drops them with no error.
3. Declaring the earlier `computer_20251124` computer use tool produces an error everywhere except Amazon Bedrock.
4. With the advisor tool (beta), a Claude Fable 5.2 executor, the model that takes the advice, requires a Claude Fable 5.2 or Claude Mythos 5.2 advisor.